# Worked example: taking the `technology` task from agent to grade

This example follows one task, `technology`, through the Eval-Driven Agent Development workshop from Anthropic's cwc-workshops repository. The workshop's agent is a Claude Managed Agent that produces slide decks as pptx files. The example assumes setup is finished.

First, the agent and the cloud environment it runs in have to exist. Both are created from YAML files with the `ant` CLI:

```bash
ant beta:environments create < resources/workshop-pptx.environment.yaml
ant beta:agents create        < resources/agent.yaml
```

The IDs that come back are pasted into `src/create-slides.ts`, where they fill in `ENVIRONMENT_ID`, `AGENT_ID` and `WORKSPACE_ID`.

With the IDs in place, the agent can produce a deck:

```bash
npm run create-slides -- technology
```

`src/create-slides.ts` starts a Claude Managed Agents session and downloads the resulting pptx. Replacing `technology` with `--all` would run the agent on every task instead.

Next, the deck becomes images, one JPG per slide:

```bash
npm run render -- technology
```

The conversion from pptx to JPG is handled by `src/render.ts` through local Docker. A separate file, `src/parse-pptx.ts`, reads a pptx and extracts structural metrics from it.

The last step scores the deck:

```bash
npm run eval -- technology
```

Grading combines programmatic checks with an LLM judge, meaning a language model that assesses the output. The command `npm run eval -- --all` grades every task the same way.